# How to resume a Python Agent SDK run after CLIJSONDecodeError

`CLIJSONDecodeError` with the text "JSON message exceeded maximum buffer size" means that a single message from Claude Code was longer than the `max_buffer_size` option allows. The default is 1,048,576 characters, which the error labels as bytes. Follow these steps in the Python Agent SDK to continue the interrupted work.

**Before you start:** nothing is rolled back. Every change a tool already made is still there, and the tool call that produced the oversized message may itself have made a change.

1. **Disconnect an open client.** If you are holding a `ClaudeSDKClient`, call `disconnect()` on it. After this error the client gets no further messages, yet Claude Code is still running and can go on making changes.

2. **Raise the limit.** Otherwise a message of the same size fails again.

   ```python
   options = ClaudeAgentOptions(max_buffer_size=64 * 1024 * 1024)
   ```

3. **Start again with the session ID.** Begin a new `query()` or a new `ClaudeSDKClient` with the larger limit. Set `resume` to the session's ID, which is `data["session_id"]` on the init `SystemMessage`.

## If the session ID was not saved

What to do depends on the kind of app.

| Your app | ID kept | ID not kept |
| - | - | - |
| Serves several users | Resume with that user's ID | Start a new session for that user |
| Runs one conversation at a time | Resume with the ID | Set `continue_conversation=True` |

`continue_conversation=True` resumes the most recent session in the working directory. It is the fallback only for an app that runs one conversation at a time.